**What decides how to split documents for RAG**

Which documents will be processed? What is the use case? How much implementation complexity is acceptable in exchange for better chunk quality? A developer building RAG (Retrieval Augmented Generation) on the Claude API answers these questions before settling on how to divide documents into pieces. The answers differ between projects, so none of the approaches wins everywhere. The decision they lead to is the pipeline's chunking strategy.